**The three navigation patterns in the Zoom plugin's singleton-hierarchy guide**

The singleton-hierarchy guide in the partner-built Zoom plugin names three navigation patterns for the Zoom Video SDK for Linux. "Feature → Helper" covers doing something yourself: find the helper object that controls that feature. "Receive Data → Pipes" covers getting something from others: subscribe to user pipes, the per-user raw data objects, or implement delegate callbacks. "Virtual Devices → Session Context" covers injecting custom data: set the virtual devices in the session context before joining the session.